**Style sheet: hyphens and underscores in Anthropic Rust SDK names**

Several names in the Anthropic Rust SDK (the beta `anthropic` crate for the Claude API) mix punctuation in ways that are easy to mistype. This sheet gives the exact forms for scripts, READMEs and source files. A Cargo feature is an optional part of the crate, and its name fills the last slot of `cargo add anthropic --features <feature>`.

| Purpose | Write | Do not write |
| --- | --- | --- |
| Feature for OpenTelemetry spans | `opentelemetry-0_33` | dots, or a second hyphen |
| Feature for the mock client | `test-util` | an underscore |
| Feature for Claude Models on Google Cloud (Anthropic managed) | `google-cloud` | an underscore |
| Module for that same platform | `google_cloud` | a hyphen |

The tracing feature uses both marks: a hyphen comes before the `0`, and an underscore separates the `0` from the `33`. Once it is on, the SDK emits one span per request to the tracer provider that your application registers.

The Google Cloud pair differs by where you type it. The shell command takes the hyphen, and the Rust import takes the underscore:

```bash
cargo add anthropic --features google-cloud
```

```rust
use anthropic::platforms::google_cloud;
```

For testing, the feature name and the import path share no words. `test-util` turns the mock on, but the type lives under `transport::mock`:

```bash
cargo add anthropic --features test-util
```

```rust
use anthropic::transport::mock::MockHttpClient;
```